**How an MCP host should present discovered tools**

A model looking for tools should get to pick how much it sees about them: just the name, the name with a description, or the full schema. It should also be able to reason about related capabilities, so the host organizes tools according to the server that supplies them. Model Context Protocol (MCP) client best practices list these as guidelines for progressive discovery (on-demand loading of tool definitions): offer multiple detail levels, and group tools by server.